**Should I drain all active sessions before adding a tool to my agent? That's how we deploy everything else. (Claude Managed Agents)**

There's no need to drain them. An agent in Managed Agents (beta) is a persisted, versioned configuration, and an update that changes it doesn't modify the existing version. It produces a new immutable one. Each session pins to a version when it's created, so sessions in progress carry on with the configuration they started with.

That makes it safe to add a tool or tweak the prompt at any time. The flip side is that running sessions won't see the new tool from that update. New sessions get the latest version unless they pin another one. To change `tools` on one running session, use `sessions.update()`.